A bare request count can still yield a rough prompt-cache hit rate for a Claude API application. Convert the volume into requests per second, call that rate lambda, and treat arrivals as Poisson. The hit rate is then approximately `1 - e^(-lambda·TTL)`, where TTL is the cache entry's time to live. If lambda times TTL equals 1, for example, the estimate is about 63%. This Poisson-arrival approximation is meant for when nothing finer than aggregate volume is available.